Preserved thinking, the Claude API check that ties each `thinking` block's `signature` to the conversation that produced it, does not require every earlier block to be replayed. It requires the blocks that are kept to form one contiguous window of the original sequence. Dropping blocks from the front is fine, as is dropping from the back or from both ends. Removing a block from the middle or reordering blocks fails the block after the gap. The check runs on Claude Fable 5.2 and 5.1, Claude Mythos 5.2 and 5.1, Opus 5.5+, Sonnet 5.5+ and Claude Haiku 5.5.